**Decision guide: which special character to type in the Claude Code prompt**

Five characters act as quick commands in a Claude Code interactive session. Each has its own condition about where or when it is typed.

**You want a command or a skill.** Type `/` at the start of the prompt.

**You want to run a shell command yourself and have Claude react to the result.** Type `!` at the start. This enters shell mode, which runs the command directly, adds its output to the session, and has Claude respond to it.

**You want to refer to a file.** Type `@` to trigger file path autocomplete.

**You want Claude to message another of your sessions.** Type `@` and at least one letter. In sessions with cross-session messaging, Claude Code adds your other live sessions on the same machine to the suggestions, and you can tell Claude to message the one you pick. This requires Claude Code v2.1.232 or later.

**You want an emoji.** If you know the shortcode, type it in full in the form `:name:` and the emoji is inserted. If you don't, type `:` and two or more characters to see suggestions.

**You want a reminder of the shortcuts.** Type `?` while the input is empty to toggle the shortcut help panel. Once the input contains text, `?` is inserted as an ordinary character, so a prompt can end in a question mark without opening the panel.